The CloudBees Unify MCP Server, a connector on the Claude marketplace, gives an AI agent direct access to the CloudBees Unify DevSecOps platform. According to its listing, an agent using it can inspect components and environments, and it can run workflows and troubleshoot them. The agent can also manage feature flags together with their targeting, orchestrate releases, and review security findings and policy results.